Every few months, Ingrid rewrites the AI tip sheet that she maintains for her architecture firm, because a new model or tool arrives and half the advice goes stale. She is looking for skills that her colleagues can keep using after the next release.

The AI Fluency Framework addresses that problem. It consists of four interconnected competencies: Delegation, Description, Discernment, and Diligence. Together they enable human-AI collaboration that is more effective, efficient, ethical, and safe, and they do so regardless of which new AI models or tools emerge. Ingrid can learn the framework in "AI Fluency: Framework and foundations," an open online course on Claude Academy that was developed from it. The course teaches learners to apply the four competencies, also called the 4D framework, to their AI interactions.